Self-hosted sandboxes for Claude Managed Agents reached developers in two steps. On May 19, 2026, they became available as an alternative to running tool execution in Anthropic's infrastructure. Ten days later, on May 29, 2026, they were added to Claude Platform on AWS, the offering that provides the Claude API through AWS with AWS billing and IAM authentication.